An operations analyst is sizing up whether an AI first pass could cope with her company's marketing material, which comes in very different lengths and shapes. She wants to know what mix another team has put through such a process.

Anthropic's August 28, 2026 post "How Anthropic employees use Claude Tag" describes the range in its own legal review queue. At the short end is one-paragraph social copy, and at the long end are 2,500-word blog drafts. The queue also holds planning documents with a dozen-plus tabs and email series with multiple variants across multiple touchpoints. Every marketing asset is examined first by Claude Tag, the product that lets people tag @Claude in a Slack thread as they would a colleague, in a dedicated channel created by product counsel Molly Villagra. The analyst can compare her own material against those four kinds of asset.